**Q: My Zoom OAuth flow failed with a four-digit error code in the 4700s. Is that a known group of errors, and where can I look it up?**

Yes, provided the number falls between 4700 and 4741. The partner-built Zoom plugin in Anthropic's knowledge-work-plugins GitHub repository, a Claude plugin for planning, building and debugging Zoom integrations, gives 4700-4741 as the range of common Zoom OAuth error codes. That range appears on the troubleshooting page of the plugin's OAuth skill, `skills/oauth/troubleshooting/common-errors.md`.

The troubleshooting page does not explain the individual codes. It sends you to the complete error reference, linked as `../references/oauth-errors.md`, which is the `references/oauth-errors.md` file inside the same OAuth skill. Look up your specific code there for the details.